Devon has a design review at three o'clock and figures he can publish his company's large React component library to claude.ai over lunch. Nobody has done this for the repository before.

The tool is `/design-sync` in Claude Code, which publishes a React design system's components as a Design System artifact, but lunch may be too short. A first-time sync verifies every component, and on a large repository that can take a few hours, so Devon should start it well ahead of the review.

Because the repository has no earlier sync, Claude asks him to confirm a name, creates a new artifact and gives him its link. One more step remains before the meeting: the new artifact is private to Devon until he shares it, so the reviewers cannot see it before he does so.